**Unset `max_tokens` on the advisor tool: expected output sizes**

With `max_tokens` left unset on the advisor tool (`advisor_20260301`, beta in the Claude Messages API), the length of the advisor model's output tracks the difficulty of the task. Anthropic's hard reasoning benchmark produced a mean of about 4,200 to 5,900 tokens. Lighter workloads typically see 1,400 to 1,800 tokens. Because of that spread, the benchmark's figures for capped and uncapped calls help size the savings ratio and are not a universal baseline.